One page is bothering Priya, who sells printed fabric by the metre: the category page for her linen range. She has a dozen ideas for changing it and no way to decide which to try first.

The `wix-stores-audit` skill in the WiX Stores Sales & CRO - Automations.app plugin, listed in the Claude marketplace, addresses this case. By its description, it audits an exact Wix Stores page and ranks evidence-backed sales and signup experiments, so the outcome is an ordered set of things to test. It is meant for product, category, gallery or storefront diagnostics and for scoped review. One condition applies: it is for use when Wix Stores has been confirmed. Priya's shop does run on Wix Stores, so she would point the skill at the exact linen category page.